**Q: My understanding is that claude-automation-recommender will write the hooks and skill files into my project once it decides what I need. Correct?**

No. The claude-automation-recommender skill in Anthropic's claude-code-setup plugin is read-only. It analyzes the codebase and outputs recommendations, and its instructions state that it "does NOT create or modify any files." If it suggests, for example, a hook that formats code or a custom skill for generating tests, nothing is added to the project at that point. Putting a recommendation in place is a separate step with two routes: users implement it themselves, or they ask Claude separately to help build it. The plugin's README repeats the point, saying the skill analyzes but doesn't modify files.